A data engineer named Tomás wrote a Claude Code skill and listed only a few git commands in its `allowed-tools` frontmatter field, expecting that list to fence Claude in. He was surprised when Claude called another tool during the same run, and surprised again when a listed shell command was stopped.

Both behaviors are expected. `allowed-tools` is a pre-approval list: it removes the approval prompt for the tools it names while the skill is invoked. It is not an allowlist. Claude can still call tools missing from the list, and those calls follow Tomás's ordinary permission settings.

The stopped command came from auto mode, whose classifier can block a Bash or PowerShell command even when `allowed-tools` names it. To actually block tools while the skill is active, he would list them in the skill's `disallowed-tools` field.